**Worked example: an endpoint and its security settings with QuickNode in Claude**

Consider an engineer who has added the QuickNode plugin from the Claude marketplace. The plugin's tagline is "Manage blockchain infrastructure right in Claude," and it delivers enterprise blockchain infrastructure management through a single connector. The illustration below pairs each thing the engineer wants with the connector tool whose name matches it.

1. The engineer starts by asking which chains there are to work with. The matching tool is `list-chains`.
2. Next comes a check of the endpoints that already exist, which corresponds to `list-endpoints`. For a closer look at one of them, the tool is `get-endpoint`.
3. A new endpoint is needed for a project, and `create-endpoint` is the tool named for that job.
4. Attention then turns to security. Reviewing the endpoint's security corresponds to `list-endpoint-security`.
5. To change the endpoint's security options, the relevant tool is `update-endpoint-security-options`.
6. Adding a rule corresponds to `create-security-rule`, and removing one that is no longer wanted corresponds to `delete-security-rule`.
7. When the project ends, `delete-endpoint` is the tool named for removing the endpoint.

The sequence touches nine tools. Four are the endpoint management tools (`list-endpoints`, `get-endpoint`, `create-endpoint`, `delete-endpoint`), one is `list-chains`, and four are the endpoint security tools. All of them arrive through the same QuickNode connector.